**What to allow on the network before connecting Claude Code to Claude for Government**

Two paths have to be open from each agency device that will run Claude Code, in early access, with Claude for Government. One serves the user's browser, and its destinations are the sign-in hosts already required by Claude Desktop. The other serves Claude Code itself, as HTTPS traffic on port 443, and its destination is the Claude for Government gateway address.